`always_ask` is a tool permission policy in Claude Managed Agents. In Anthropic's Deal Desk workshop app, tools with this policy pause the run, and the UI surfaces Allow / Deny buttons. The pause is resolved by a `user.tool_confirmation` event, sent with `client.beta.sessions.events.send()`, the same method used for chat messages. Participants implement this as TODO 6 in the route file `app/api/confirm/[id]/route.ts`.